`claude_code.token.usage`, the Claude Code telemetry metric for token consumption, supplies the capacity check in the Claude Code ROI guide's comparison of subscriptions with pay-as-you-go billing. The guide, in Anthropic's claude-code-monitoring-guide repository, uses it in pseudocode to compute average tokens per user per month and then counts the users who would exceed the Claude Pro tier limit.

```
avgTokensPerUserPerMonth = sum(claude_code.token.usage) by (user.account_uuid) / activeUsers
// Determine if users would hit subscription limits based on usage patterns
usersExceedingProTier = count(users where avgTokensPerUserPerMonth > proTierLimit)
```